**Decision guide: choosing a command in the LSEG Financial Analytics Plugin**

The LSEG Financial Analytics Plugin in Anthropic's anthropics/financial-services repository offers eight slash commands: `/analyze-bond-rv`, `/analyze-fx-carry`, `/research-equity`, `/analyze-swap-curve`, `/analyze-option-vol`, `/review-fi-portfolio`, `/macro-rates` and `/analyze-bond-basis`. A corresponding skill backs each one with deep domain knowledge. This guide sorts out three of them by the question being asked.

**If the question is whether a bond looks rich or cheap,** choose `/analyze-bond-rv`, where "rv" refers to relative value. The command decomposes spreads and runs scenario stress testing. The `bond-relative-value` skill deals with spread frameworks, rich-cheap analysis and the measures G-spread, Z-spread and OAS (option-adjusted spread).

**When the subject is a currency carry trade,** use `/analyze-fx-carry`. It evaluates FX carry trade opportunities with spot, forwards, the vol (volatility) surface and historical context. Carry mechanics, carry-to-vol ratios, and G10 and EM (emerging market) carry dynamics are the subject matter of the `fx-carry-trade` skill.

**For option volatility itself,** run `/analyze-option-vol`. This analysis includes the vol surface, the Greeks (an option's price sensitivities) and a comparison of implied with realized volatility. The `option-vol-analysis` skill covers vol surface interpretation, the SABR model, Greeks and implied vs realized vol.

A vol surface features in both of the last two commands. In `/analyze-fx-carry` it is one element in evaluating a carry trade, while `/analyze-option-vol` is the command whose stated purpose is volatility analysis.